**Porting notes: moving a WIF setup tool from Python to TypeScript, Java or Rust**

Suppose a small Python tool creates the identity for a new workload through the Claude Admin API, and another team wants it in their own language. The tool manages Workload Identity Federation (WIF), in which a federated token acts as a service account: a non-human identity whose ID begins with `svac_`.

```python
import anthropic

client = anthropic.Anthropic()

service_account = client.organization.service_accounts.create(
    name="inference-worker", organization_role="developer"
)
print(f"id: {service_account.id}")
```

Keep the values when porting. The role is `developer`, and the response is an object with `"type": "service_account"` along with `id`, `name`, `organization_role` and `created_at`. The client must send an OAuth token with the `org:admin` scope in every language.

What changes is the path to each resource.

**TypeScript** stays closest to Python. Federation issuers (registered OIDC providers) are `client.organization.federation.issuers`, and federation rules are `client.organization.federation.rules`, spelled the same way in both SDKs. Only the two-word name moves: Python's `client.organization.service_accounts` becomes `client.organization.serviceAccounts`.

**Java** turns every segment into a method call. Use `client.organization().serviceAccounts()` for service accounts, `client.organization().federation().issuers()` for issuers and `client.organization().federation().rules()` for rules.

**Rust** shares Java's chains for issuers and rules, character for character. Its service-account accessor keeps the underscore: `client.organization().service_accounts()`.

Two checks catch most porting slips among these four SDKs. First, look at the parentheses: Java and Rust have them after each segment, and Python and TypeScript do not. Second, look at the casing of the service-account name: Python and Rust write `service_accounts`, while TypeScript and Java write `serviceAccounts`.